Between service calls, a plumbing contractor has about five minutes to look at paperwork, and a long list of bookkeeping questions will simply go unread. The ap-processor skill in Anthropic's small-business plugin plans for an owner like him. Bills that Claude cannot code automatically go on a "needs your call" list, and the skill's coding rules tell Claude to keep that list short and specific. The reasoning is stated plainly: "an owner will answer four questions and will ignore forty." Each entry carries a proposed code and one line of reasoning. Bills whose vendor history agrees across at least three prior bills, with nothing on the new bill contradicting it, are coded automatically and stay off the list.